# Design note: system prompt recording across Claude Code versions and platforms

A wrapper that launches Claude Code on many machines should not assume that all of them treat the system prompt alike. The current default is recording: Claude Code builds the prompt once, on the first request of a conversation, applies the text of any system prompt flags (`--system-prompt`, `--system-prompt-file`, `--append-system-prompt`, `--append-system-prompt-file`), and saves the result in the session for reuse until compaction. The `--system-prompt-snapshot` flag, which needs v2.1.257 or later, takes `on` or `off` to control that reuse.

Two version boundaries affect whether recording occurs:

| Version | Sessions affected | Behavior |
| :- | :- | :- |
| Before v2.1.265 | Launched with any system prompt flag | Recording was turned off unless `--system-prompt-snapshot on` was also passed |
| Before v2.1.268 | Sessions that don't fetch feature flags, including those on Amazon Bedrock, Google Cloud's Agent Platform, and Microsoft Foundry | The prompt was rebuilt on every request, and `--system-prompt-snapshot` had no effect |

Take this command as a test case:

```bash
claude --append-system-prompt "Always use TypeScript" --system-prompt-snapshot on
```

On v2.1.260, in a session that fetches feature flags, the explicit `on` was what kept recording active, because the append flag alone would have disabled it. On v2.1.266 in an Amazon Bedrock session, the same `on` changed nothing, and each request received a rebuilt prompt.

One exception depends on the launch mode rather than on those version boundaries. Bare mode, entered with `--bare` or `CLAUDE_CODE_SIMPLE=1`, does not record the prompt outside of cloud sessions unless `--system-prompt-snapshot on` is passed. A wrapper can read the installed version with `claude -v`.